Swapping the prefix `cma-server` for `cma-onprem` translates most object names in a command when a self-hosted Claude Managed Agents cluster, first installed at 0.15.0 or earlier, has kept its old names. It yields `cma-onprem` for the server's Deployment and Service, `cma-onprem-migrate` for the migration Job, `cma-onprem-environment-<name>` for environment Jobs, `cma-onprem-db` for the database password Secret and `cma-onprem-upstream` for the inference provider's credential Secret. The exception is the Secret holding the server API key and encryption key, where `cma-server-keys` becomes `cma-onprem-server`. These names apply under `earlierNames: true` in the server values file.